How much gets rebuilt after a teacher requests a change depends on the format of the lesson materials. Word documents are rendered again, whereas Docs and canvas output is touched only in the parts and pages where content is different. Claude takes the procedure from the file for the output path in use. The rule appears in Step 5d, on revisions, of the `k12-lesson-differentiation` skill in Anthropic's anthropics/k12-teacher-skills repository.